Interlibrary loans are coming to a public library's reference chat, which means one new tool definition and a revised prompt. Patrons with open chats will be mid-question when the release lands.

On the Claude API, preserved thinking ties each replayed `thinking` block to the conversation before it, and a prefix check verifies that nothing there changed. New `system` or `tools` content therefore counts as a change in every conversation already under way. Give the loan tool and new prompt to chats started after the release. Each open chat keeps receiving the `system` and `tools` from its last successful request.

Some changes still go to running chats. A tool removed or an instruction changed for safety arrives as an appended `tool_removal` block or system message. A secret, injected text or personal data that must be deleted is removed there too, along with all thinking blocks.